**Vague versus descriptive command descriptions**

"Do the thing" says nothing about what a command does, while "Review pull request with security and quality checks" names the action and its focus. The first is labeled a bad, vague description and the second a good, descriptive one. Both are sample values for the `description` frontmatter field of a Claude Code slash command, given under command discovery in the marketplace-considerations reference of plugin-dev's command-development skill, which calls for descriptive wording in commands distributed through marketplaces.